Group-level plugin access is a Claude Enterprise feature that overrides a plugin's organization-wide installation preference for specific groups. An admin could, for example, auto-install a plugin for the Engineering group, make it available for Legal to install on their own, and hide it from everyone else. It is set in Organization settings > Plugins & skills, which requires an Owner or a custom role that includes managing the organization's libraries.